The Claude Tag API can't restore every plugin that gets removed from a Bundle, which loads plugins into Claude's Slack sessions. A plugin limited to a group of members is one example that it can't add back. For organizations with restricted changes, it might be impossible to add any plugin back. The API is in beta and available to Claude Enterprise organizations only.